**Where to view Claude Code adoption or per-user spend in a dashboard**

To see each user's Claude Code usage and spend in an organization that deploys through Claude Console, an administrator opens platform.claude.com/claude-code. Adoption metrics, contribution metrics, and a leaderboard appear at another address, claude.ai/analytics, which serves organizations on Teams and Enterprise plans. Both pages are versions of the Claude Code analytics dashboard, and the organization's provider decides which one applies.